**Softr**

Softr is an AI app builder that turns data into apps, portals and automations, according to its listing in the Claude marketplace. The listing's tagline reads "Build internal tools, workflows and databases all in one platform." Softr is offered there as a connector for Claude, which gives Claude direct access to a user's Softr workspace.